A voice assistant for a car repair shop has finished booking a service slot, and it needs one plain sentence to read aloud to the customer. The developer printed `response.content` and got a list of blocks where a string was expected.

On the Claude API, a response's content is an array of typed blocks. An agentic loop runs tools until `stop_reason` is no longer `"tool_use"`, and the final natural-language answer sits in a text block of the last response. The code finds that block by its type and reads its `text` attribute.

With the Anthropic Python SDK, placed after the `while` loop exits:

```python
final_text = next(block for block in response.content if block.type == "text")
print(final_text.text)
```

At that point `response` holds the result of the last `client.messages.create` call. `final_text` is the block object, and `final_text.text` is the string to pass to the speech step.